**Lab exercise: summarize a sublease PDF with the Anthropic Python SDK**

In this lab you turn a PDF at a `url` into a Claude summary, given a list of strings named `details_to_extract`.

*Part 1: prepare the text.* Claude's input must be extracted from the PDF and cleaned first. Spaces in the URL become `%20`, `requests` downloads the file, and `BytesIO` keeps it in memory. `get_llm_text()` reads pages with `pypdf` and removes page numbers and surplus whitespace with regular expressions.

```python
from io import BytesIO
import re
import pypdf
import requests

def get_llm_text(pdf_file):
    reader = pypdf.PdfReader(pdf_file)
    text = "\n".join([page.extract_text() for page in reader.pages])
    text = re.sub(r"\n\s*\d+\s*\n", "\n", text)
    return re.sub(r"\s+", " ", text)

response = requests.get(url.replace(" ", "%20"))
document_text = get_llm_text(BytesIO(response.content))
```

*Part 2: write the prompt.* Inside the function below, build `prompt` in this order: the line "Summarize the following sublease agreement. Focus on these key aspects:", the list joined by `"\n".join(details_to_extract)`, a format example with `- Sublessor: [Name]` inside `<parties involved>` tags, and finally the label "Sublease agreement text:" followed by the agreement.

```python
client = anthropic.Anthropic()

def summarize_document(
    text, details_to_extract, model="claude-opus-5-6", max_tokens=16000
):
    prompt = ...  # your work for Part 2
    response = client.messages.create(
        model=model,
        max_tokens=max_tokens,
        system="You are a legal analyst specializing in real estate law, known for highly accurate and detailed summaries of sublease agreements.",
        messages=[{"role": "user", "content": prompt}],
    )
    return next(block.text for block in response.content if block.type == "text")
```

*Part 3: check your reading.* The role sits in `system`, while instructions and document share one `user` message. A call with two arguments uses Claude Opus 5.6 and a `max_tokens` of 16000. The return line selects the first block in `response.content` whose `type` is `"text"`.